The screenshot helper in a payroll bureau's desktop agent sometimes fails with an exception that names the temp file's full location on the server. The developer lets it propagate and assumes the SDK will scrub it. The driver extends `BetaAbstractComputerToolset20260801`, the beta computer use class in the Claude Python SDK, and runs with `claude-opus-5-5`.

No scrubbing happens. The SDK doesn't hide local paths in a computer tool's error text or in the text a tool returns. Claude reads both, cut at 4,096 characters. Each tool should catch its exceptions and raise `ToolError` with text the developer chose (in TypeScript, throw it):

```python
def screenshot(self, context, input):
    try:
        data = self.display.png_base64()
    except Exception:
        raise ToolError("Could not capture the screen.")
    return BetaScreenshotResult(data=data, media_type="image/png")
```

Here `self.display` is the developer's own desktop wrapper.